The LegalZoom plugin in the Claude plugin marketplace responds to plain questions as well as to its `/review-contract` command, which runs a contract risk assessment. Its listing offers two sample questions. One is "Review this NDA for red flags" and the other is "What are the liability risks in this agreement?" Both are written in ordinary language.